Owen, a technical writer, has a helper in Claude Code that checks links across his product's help pages. It does the job, but it eats more usage than such a chore deserves, and its lengthy reports crowd his conversation.

His helper is a subagent, a worker to which Claude delegates a task, and two changes cut its cost. The first is one line in the subagent's definition:

```
model: haiku
```

Simple work like checking links, or collecting the files that import a module, doesn't need the bigger model, and Haiku costs a lot less per request.

The second change is to ask for short summaries back. If Owen runs twenty such checks and each returns a full report, those results fill his context anyway. A brief list of broken links avoids that.